**Archived certificate missing from my tunnel's list**

*An archived cert on my tunnel doesn't show up when I list certificates with the Claude API. Bug?*

Not a bug. The List Tunnel Certificates endpoint, `GET /v1/tunnels/{tunnel_id}/certificates`, excludes archived certificates by default. The optional boolean query parameter `include_archived` controls this and defaults to false. Set it to true to get archived certificates in the results:

```bash
curl "https://api.anthropic.com/v1/tunnels/$TUNNEL_ID/certificates?include_archived=true" \
    -H 'anthropic-version: 2026-10-21' \
    -H 'anthropic-beta: mcp-tunnels-2026-06-22' \
    -H "Authorization: Bearer $ANTHROPIC_API_KEY"
```

The `anthropic-beta` header shown is required because the Tunnels API is in research preview, which also means it may change without a deprecation period.